**Message role alternation on Amazon Bedrock**

Role alternation is the ordering rule for messages sent to Claude through the Amazon Bedrock API. Each message has a role, user or assistant, and the roles must follow the pattern user → assistant → user → assistant. Two user messages must never appear in a row, and neither may two assistant messages. The API requires this alternating order, which also reflects how a natural conversation flows.